**Q: I was told that supporting old and new MCP clients means running two separate endpoints. Do I really need to split my server?**

No split is required. Under Model Context Protocol revision `2026-07-28`, a dual-era server, one that supports both modern clients (per-request `_meta`) and legacy clients (the `initialize` handshake of `2025-11-25` and earlier), MAY serve both eras concurrently on the same endpoint or process. The server tells clients apart by their opening move: modern `_meta` gets stateless handling under `2026-07-28`, while `initialize` selects legacy semantics for that stdio process or HTTP session. Since the rule is a MAY, sharing one endpoint or process is permitted but not mandatory.